**`best_effort`: a test mode with a cost**

`best_effort` is the `mode` value to send along with a fallback credit token when the goal is diagnosis:

```text
mode: "best_effort"
```

Used in a test, it lets the developer read `reason` in the response. The setting belongs to fallback credit, a Claude Platform beta (header `fallback-credit-2026-07-01`) in which a refusal's token is presented on a retry to another model. The test is not free, because the request that carries it is billed.